**Breaking Claude Code tokens, cost, and code changes down per model**

To compare token use, cost, or lines of code across models in a Claude Code dashboard, query `claude_code.token.usage`, `claude_code.cost.usage`, or `claude_code.lines_of_code.count` and group by the attribute named `model`, which those three OpenTelemetry metrics carry. For other kinds of segmentation, the standard attributes that Claude Code attaches to its telemetry work on all of the metrics it exports.